**Q: Claude Code on my Windows laptop says it requires either Git for Windows or PowerShell. What exactly do I install, and does the choice matter?**

Either option fixes the error, which appears when Claude Code finds neither shell.

- **PowerShell:** install PowerShell 7 from https://aka.ms/powershell. It provides the `pwsh` command.
- **Git for Windows:** download it from git-scm.com/downloads/win, choose "Add to PATH" during setup, and restart your terminal once installation finishes.

The choice matters if you work with Bash-based scripts and tooling, because installing Git for Windows enables the Bash tool in Claude Code. Without Git Bash, Claude Code uses the PowerShell tool.